# What the Message Batches API offers over one-at-a-time calls

Anthropic's Message Batches API accepts many Messages API requests in a single submission and works through them asynchronously, so answers arrive later instead of right away. Giving up the immediate response brings two gains over sending each request to Claude individually: usage is billed at 50 percent of the standard API prices, and throughput is higher.